**Workspace keys survive user removal in Claude Console, so keys in the Claude Code workspace do too, right?**

No, the Claude Code workspace has its own rule. Each API key in that workspace is bound to the member who created it, and the key stops working when that member is removed from the organization. Ordinary workspace API keys continue to work after a removal, which is probably where the assumption came from.

For offboarding, this means that removing a developer from the organization also ends the keys they created in the Claude Code workspace. It also means that anything else relying on one of those keys loses access at that point. Before removing a member, check whether a teammate or script uses a key that member created there.